A team lead wants to know how often developers keep the file changes Claude Code proposes and how often they turn them down. So far he has only anecdotes from code review.

The List User Activity endpoint, `GET /v1/organizations/analytics/users`, reports this to organizations on a Claude Enterprise plan through an API key with the `read:analytics` scope. Each user's `claude_code_metrics.tool_actions` object breaks the counts out by file modification tool: `edit_tool`, `multi_edit_tool`, `notebook_edit_tool` and `write_tool`. Every entry has an `accepted_count` and a `rejected_count` of tool proposals. With illustrative values:

```json
"tool_actions": {
  "edit_tool": {"accepted_count": 42, "rejected_count": 6},
  "multi_edit_tool": {"accepted_count": 9, "rejected_count": 1},
  "notebook_edit_tool": {"accepted_count": 0, "rejected_count": 0},
  "write_tool": {"accepted_count": 12, "rejected_count": 3}
}
```

Dividing accepted by accepted plus rejected gives him an acceptance rate per tool.